**`anthropic.Anthropic(api_key=...)`**

`anthropic.Anthropic` creates the client that the Anthropic Python SDK uses to call the Claude API. Its `api_key` argument holds the Claude API key. The argument can be left out, in which case the value defaults to `os.environ.get("ANTHROPIC_API_KEY")`. The Claude Cookbook's Deepgram notebook (April 10, 2024) sets the key explicitly, with a placeholder for the reader to replace:

```python
import anthropic

client = anthropic.Anthropic(
    # Defaults to os.environ.get("ANTHROPIC_API_KEY")
    api_key="🔑🔑🔑 Your API Key here! 🔑🔑🔑"
)
```